**How to size, submit and collect a set of prompts with Message Batches in Python**

These steps use the Anthropic Python SDK to process several customer reviews as one Message Batch, which is an array of Messages API requests submitted together through `client.messages.batches`.

**Step 1: check the input size first.** `client.messages.count_tokens` takes the model and messages and counts tokens before the request is made. The number is in `input_tokens`.

```python
from anthropic import Anthropic

client = Anthropic()
reviews = {"review-1": "Great kettle.", "review-2": "The lid broke."}

for text in reviews.values():
    count = client.messages.count_tokens(
        model="claude-opus-5-6",
        messages=[{"role": "user", "content": f"Summarize: {text}"}],
    )
    print(count.input_tokens)
```

**Step 2: create the batch.** Every item in `requests` has two keys. `custom_id` is an identifier for the request, and `params` holds the same parameters that a standard Messages API request would take.

```python
client.messages.batches.create(
    requests=[
        {
            "custom_id": review_id,
            "params": {
                "model": "claude-opus-5-6",
                "max_tokens": 1024,
                "messages": [{"role": "user", "content": f"Summarize: {text}"}],
            },
        }
        for review_id, text in reviews.items()
    ]
)
```

**Step 3: wait for processing to finish.** A batch has been processed when its `.processing_status` equals `'ended'`, and the results can be accessed from that point.

**Step 4: read the results.** Pass the batch's ID to `client.messages.batches.results` and loop over the entries. Test `entry.result.type` first, and read the message content from the entries whose type is `"succeeded"`.

```python
batch_id = "batch_abc123"
for entry in client.messages.batches.results(batch_id):
    if entry.result.type == "succeeded":
        print(entry.result.message.content)
```